**An explicit 2020-12 implementation among MCP SDKs**

Support for JSON Schema 2020-12 reached two Model Context Protocol (MCP) SDKs by different routes, as recorded in the Final proposal SEP-1613 (created 2025-10-06). One was compatible because its schema library, Pydantic, defaults to that dialect; this was the Python SDK. The other had implemented 2020-12 explicitly and finished the work, which a participant confirmed in the discussion on PR #655. The SDK with the completed explicit implementation was the MCP Go SDK.